The `multiagent` field of a Claude Managed Agents (beta) agent lets that agent hand work to other agents. The handoff can go to subagents or happen in dynamic workflows, and the agent can optionally consult an advisor model as well. With the `multiagent_20261001` type, dynamic workflows are on unless you disable them.